`text_stream` and `get_final_message()` belong to the object opened by `client.messages.stream(...)`, the context-manager streaming helper of the Anthropic Python SDK. The first yields the reply's text as it streams, and the second returns the final message, which `to_json()` can render for printing. The helper also provides accumulation and SDK-specific events.

```python
import asyncio
from anthropic import AsyncAnthropic

client = AsyncAnthropic()


async def main() -> None:
    async with client.messages.stream(
        max_tokens=1024,
        messages=[{"role": "user", "content": "Say hello there!"}],
        model="claude-opus-5-6",
    ) as stream:
        async for text in stream.text_stream:
            print(text, end="", flush=True)
        message = await stream.get_final_message()
        print(message.to_json())


asyncio.run(main())
```